**Google Cloud KMS key for an EFS customer: extra label and return value**

A Google Cloud KMS key made by a platform's customer for Enterprise Frontier Safeguards (EFS) on Claude Platform carries two labels. The organization label comes from Anthropic's Google Cloud KMS guide. At that same step, the customer adds `anthropic-efs-user-profile` and sets it to their user profile ID in lowercase, so `uprof_011CZkZCu8hGbp5mYRQgUmz9` is written as `uprof_011czkzcu8hgbp5myrqgumz9`. The customer then sends the key's full resource name to the platform company for registration.